**How to check an agent's security settings with Claude Code**

Claude Code ships with the Claude API skill, which includes a command that compares a Claude Managed Agents (beta) setup with Anthropic's secure deployment recommendations.

**1. Prepare.** Update Claude Code first. Then set up the `ant` CLI for the workspace that the agent belongs to. Both steps come before the command is run.

**2. Run the command in Claude Code.**

```text
/claude-api managed-agents-secure
```

It checks three things: the agent, its environments, and its vaults. The command makes no changes to any of them.

**3. Read the report.** You get a list of settings to change, each with its recommended value. You also get questions that only you can answer.

**4. Make the changes yourself.** These are some of the recommendations that the setup is measured against:

- *Network.* A cloud environment should have `networking.type` set to `limited`, allowing just the hosts the agent needs.
- *Tool set.* On the agent toolset, `default_config.enabled` should be `false`, with the needed tools then enabled. Java and PHP call the setting `defaultConfig.enabled`, and C# and Go call it `DefaultConfig.Enabled`.
- *Web tools.* Both `web_fetch` and `web_search` should have an `allowed_domains` allowlist (`allowedDomains` in Java and PHP, `AllowedDomains` in C# and Go). The `web_fetch` list holds only sites the agent needs, and the `web_search` list holds sites you want results from.

If the agent runs on Amazon Bedrock, check what differs on that platform first, because some of these security settings are unavailable there or have other defaults.